When software rather than a person calls the Claude API, it can act as an identity that has a name but no email address, no password, and no way to log in to the Claude Console. Both a token minted by Workload Identity Federation and a service account key act as this identity, which exists at the organization level. Anthropic calls it a service account, and its ID starts with `svac_`.